**Looking up connector requests in an organization**

A single connector request is addressed by its `directory_connector_id`, the value that fills the path in GET /v1/organizations/connector_requests/{directory_connector_id}, and that call yields a `BetaConnectorRequest`. Dropping the ID and calling GET /v1/organizations/connector_requests yields a `SyncPageCursor[BetaConnectorRequest]` instead. In Anthropic's Python SDK these two reads are `retrieve(directory_connector_id, **params)` and `list(**params)`, found on the beta resource `client.beta.organization.connector_requests` of the SDK client `client`.

```python
requests_page = client.beta.organization.connector_requests.list()
single_request = client.beta.organization.connector_requests.retrieve(
    directory_connector_id
)
```